Priya is on call for a logistics company's platform team, and one of the endpoints that collects the organization's traces has been switched off. Before escalating, she wants to know whether a colleague did it or whether the API did.

The Anthropic Terraform provider's `anthropic_beta_telemetry_destinations` data source answers this in `items.state.disabled.reason`. That read-only attribute records whether a caller or the API disabled the telemetry destination and, when the API did, why. It has four nested attributes:

- `caller`
- `invalid_address`
- `redirect`
- `sustained_failure`

Priya finds the destination in `items` and reads its `reason`. Terraform does not change `state`, so to enable a destination again after the API disables it, she uses the Console or the API. `terraform apply -replace` also gives an enabled destination, but it deletes the old one first, so export stops if the API refuses the new one.